`session.error` is the event type through which a Claude Managed Agents (beta) session reports errors, so checking for it is one step in debugging. Reviewing tool results is another, because failed tools are often the explanation when an agent does something unexpected. In the Claude Console's session viewer, the Inspector side panel has a **Tools** tab that shows failures for each tool.